**Q: What's the minimum a Claude Code skill needs? And where does the slash command name come from?**

Every skill needs a `SKILL.md` file with two parts. YAML frontmatter between `---` markers tells Claude when to use the skill. The markdown below it holds the instructions that Claude follows when the skill runs.

```yaml
---
description: Summarizes uncommitted changes and flags anything risky. Use when the user asks what changed, wants a commit message, or asks to review their diff.
---

Summarize the uncommitted changes in two or three bullet points, then list any risks you notice.
```

The command that you type comes from the skill's directory name, or from the frontmatter `name` when you set one. Saved in a `summarize-changes` directory with no `name`, this file becomes `/summarize-changes`. The `description` helps Claude decide when to load the skill automatically.